**What does "Shell cwd was reset to ..." mean in Claude Code?**

*Claude ran `cd /tmp` to look at something, and the output ended with that message. Did the command fail?*

The message is about the working directory. By default, when a Bash tool command that uses `cd` ends outside both the project directory and any additional working directories, Claude Code puts the working directory back to the project directory. It then appends `Shell cwd was reset to <dir>` to the tool result. Since `/tmp` presumably isn't one of those directories, later Bash commands won't start there. In the main session, a `cd` carries over only when the command exits 0, isn't left in the background, and ends within the allowed directories.